**Decision guide: shortening screenshot history in a computer use loop**

An agent loop built on Claude's computer use tool resends its conversation with every request, and each screenshot in that conversation contributes about 1,000–1,800 input tokens. The Claude API also limits how many images a request may hold and how large the request may be, so a long loop has to shorten its history before hitting either limit. The right method depends on the model.

**Does the model have preserved thinking?** Use on-demand compaction, a beta feature. Stay away from pruning, meaning the removal of older screenshots. On these models, taking out a screenshot invalidates all thinking blocks that come after it in the existing history, and sending those blocks can produce a 400 error.

**Preserved thinking, but compaction is not an option?** Prune several screenshots in one pass and drop the thinking blocks that became invalid. Claude carries on without that reasoning, and the price can be additional output tokens.

**Any other model?** Prune. Do it in groups, since deleting one screenshot per turn invalidates the prompt cache on each turn. A sensible starting point is to prune once every 25 turns and retain the three most recent screenshots.

**What about tool result clearing?** It reduces tokens and leaves thinking valid, which makes it useful for token savings. It does nothing for the request limits, however: a cleared screenshot is still counted toward the image count and request size. A loop that is approaching those limits needs compaction or pruning even when tool result clearing is in use.